To make her table sortable, a developer evaluating a real-estate listing writer embeds all the results as JSON inside a `<script>` block. One model output includes `</script>`, which ends the block early and leaves the table empty. Her rendering code also assigns each output with `innerHTML`, so tags in the text become live markup.

Custom pages for a Claude hillclimb or eval, written in addition to `report.html`, treat model output as inert data. Two rules apply to embedded JSON. When the JSON is written into the `<script>` block, `<` is written as `\u003c`. When the data is rendered, it goes through `textContent`, never `innerHTML`. In JavaScript:

```js
// build script
const embedded = JSON.stringify(rows).replace(/</g, "\\u003c");

// in the page
cell.textContent = row.output;
```

The listing text then appears literally, with any angle brackets shown as characters.